**Q: We call Claude through a few different clouds. Can I use one table of prompt caching size thresholds for all of them?**

For most of them, yes. Each Claude model has a minimum cacheable prompt length (512 tokens for Claude Opus 5.6, for example), and that minimum applies wherever the model is offered on the Claude API, Claude Platform on AWS, Claude Models on Google Cloud (Google managed) and Claude in Microsoft Foundry.

Treat Amazon Bedrock (`bedrock-mantle`) separately, because AWS operates it. Its minimums, its failure behavior and the names of its usage fields are covered in the [Bedrock prompt caching documentation](https://docs.aws.amazon.com/bedrock/latest/userguide/prompt-caching.html). Note that Claude Platform on AWS and Amazon Bedrock are different offerings, and only the first is in the shared group.